`_state.json`, `metrics.md` and `narrative.md` sit at the top level of a hillclimb working directory, where an eval-driven improvement loop for a Claude-powered app keeps its state. `_state.json` carries loop state plus report config. `metrics.md` is a free-text markdown rubric of what each metric means, and the full viewer renders it. `narrative.md` is a model-authored running executive summary that is rewritten after every round.

```
.claude/hillclimb/<flow>/
  _state.json
  metrics.md
  narrative.md
```